A skeptical reviewer on a video game QA agent asks how caching could help the consulted model at all, given that the bug-hunting conversation is different every time that model is asked for a plan.

The conversation grows, but only at the end. With the advisor tool (beta, header `advisor-tool-2026-03-01`), the advisor model's prompt on call N is the prompt from call N-1 with one segment appended, so its prefix stays stable. When `caching` is set on the `advisor_20260301` tool definition, every advisor call writes a cache entry. The following call reads up to that point and pays only for the delta, meaning the new segment.

Evidence appears in `usage.iterations`. From the second `advisor_message` entry onward, `cache_read_input_tokens` should be above zero. In Python:

```python
reads = [
    step.cache_read_input_tokens
    for step in response.usage.iterations
    if step.type == "advisor_message"
]
```